# Annotated session log: clearing a retention error for Claude Fable 5.2

An administrator in an organization with a legacy zero data retention (Legacy ZDR) arrangement kept this log. Claude Fable 5.2 is a Covered Model, which means it requires 30-day data retention unless the organization qualifies for zero data retention with it.

**10:02.** The Claude API answers a request from the `evals` workspace with status 400:

```json
{
  "type": "error",
  "error": {
    "type": "invalid_request_error",
    "message": "In order to access this model, your organization or workspace must have data retention enabled."
  }
}
```

*Note:* The message means that the data retention configuration doesn't meet the Covered Model's requirement.

**10:09.** Listed what else runs in `evals`.

*Note:* The setting covers the workspace's requests to every model, including models that aren't Covered Models. Other workspaces keep Legacy ZDR. In the default workspace, it can also cover requests from people who didn't choose a workspace.

**10:15.** Opened `platform.claude.com/data-controls/retention` in the Claude Console and picked `evals` from the dropdown menu at the top. Selected **Standard data retention** and clicked **Save**.

*Note:* Some organizations, such as those approved for Enterprise Frontier Safeguards, see this option labeled **Anthropic managed**.

**10:17.** Reviewed and accepted the terms in the confirmation dialog box.

*Note:* Clicking **Save** isn't enough, since retention turns on only after the terms are accepted. An organization whose Business Associate Agreement covers protected health information (PHI) only under ZDR must keep PHI out of a workspace with 30-day retention.

**10:19.** Reloaded the page. The option is still selected for `evals`.

**10:21.** Sent the Claude Fable 5.2 request again from `evals`, and it succeeded.